**What a timing can and can't show on the Claude API**

A timing records how long a Claude API request took. It holds no information about whether the answer was any good. Timing one request is often the cheapest way to see the effect of caching, a shorter prompt or a per-call setting, but the result covers speed only. The change must still meet the project's eval, its test of answer quality, before anyone calls it a win. Where no eval exists, the timing is labeled "quality not checked".